Every quarter, Hiro, an enterprise architect at a manufacturer, updates a spreadsheet of the services his company runs. Some live on AWS Bedrock, some behind Kong, some on Apigee and some on Google Vertex. The spreadsheet is out of date soon after he finishes it, and he wants to stop compiling it by hand.

The Scan feature of the MuleSoft MCP (Model Context Protocol) server is aimed at this chore. According to the MuleSoft listing in the Claude marketplace, Scan will "automatically surface services across AWS Bedrock, Kong, Apigee, Google Vertex, and more, without manual cataloging." All four of Hiro's platforms are named, and the phrase "and more" says the coverage extends beyond them, though the listing does not name the others. He adds the plugin with the listing's "Add to Claude" button.